**Comparing the file types in a Zoom cloud recording response**

A Zoom recordings response includes multiple file types. Eight are listed in the recordings reference of the `rest-api` skill in the Zoom plugin, found under `partner-built/zoom-plugin` in Anthropic's knowledge-work-plugins GitHub repository. That file documents the Zoom REST API endpoints for accessing and managing cloud recordings.

Four of the types are views, and they differ on two points: whether the screen share is included, and whether the view is speaker or gallery.

| | Speaker | Gallery |
|---|---|---|
| With screen share | `shared_screen_with_speaker_view` | `shared_screen_with_gallery_view` |
| View only | `active_speaker` | `gallery_view` |

The naming is not fully symmetrical. The gallery-only type is `gallery_view`, whereas the speaker-only type is called `active_speaker`.

The remaining four types hold other material from the meeting:

| Type | Content | Format named in the reference |
|---|---|---|
| `audio_only` | Audio file | M4A |
| `audio_transcript` | Transcript | VTT |
| `chat_file` | Chat transcript | None named |
| `timeline` | Meeting timeline | None named |

An integration that wants the shared screen alongside the speaker would select `shared_screen_with_speaker_view`, while one that needs only sound would select `audio_only`.

The reference gives a single pattern for downloading. The caller takes the download URL from the recording files and requests it with an access token appended, because download URLs require authentication:

```bash
GET {download_url}?access_token={token}
```